Physical-therapy practices use a vendor's Claude-based assistant to draft follow-up messages, and the prompts include patients' treatment details. The vendor holds a Business Associate Agreement (BAA) with its cloud provider and assumes that this allows it to keep retained prompts in its own Cloud Storage bucket.

Enterprise Frontier Safeguards (EFS), the beta (Preview) feature that stores retained prompts and responses in a platform's own bucket, is not an option for this traffic. EFS must not be used for traffic that includes protected health information (PHI), and a BAA with the cloud provider does not change that rule.

A second limit applies to the whole organization. If the vendor's company has a BAA with Anthropic, EFS is not currently available for its organization on Claude models on Google Cloud (Google managed).